**Briefing: AI Visibility - Automations.app**

AI Visibility - Automations.app is a plugin listed in the Claude marketplace on claude.com. Its subject is how brands show up in the answers that AI assistants give. The listing describes the plugin as 14 evidence-based skills, and it names the ground they cover: sampled AI answer visibility, prompt panels, brand mentions, citations, recommendations, competitive gaps, factual accuracy, variation and reporting across AI assistants.

*What kind of plugin it is.* The listing calls it instruction-only. By that account it ships with no built-in network client, no telemetry and no live integration. A team considering it should read it as a set of instructions for analysis, with no built-in connection to the assistants being studied.

*Establishing a baseline.* The skill `ai-visibility-baseline` defines what the listing calls a defensible cross-assistant brand visibility baseline. It works from two inputs: sampled prompts, and the responses captured for them. The word "cross-assistant" means that the baseline spans more than one AI assistant.

*Reporting the results.* The skill `ai-visibility-executive-report` prepares a briefing that is linked to evidence. According to the listing, the briefing keeps four things apart:

1. presence
2. citation
3. factual accuracy
4. next actions

These two skills are among those named on the plugin's marketplace page, and they account for two of the 14. Both are described in terms of evidence: the baseline rests on captured responses to sampled prompts, and the executive report is evidence-linked.